"All egress goes through the proxy, and we don't open inbound ports." That was the reply a platform engineer at a car-rental company got from the network team. She wanted branch managers to query the private fleet-maintenance server from claude.ai.

An MCP tunnel in Claude Enterprise works with that rule. The tunnel lets an organization add a private Model Context Protocol (MCP) server as a custom connector. Its software, the tunnel stack, is a few containers that run in your own network. One of them, `tunnel-client`, connects out to Anthropic with a connect token and stays connected, and Claude's requests arrive over that connection.

Her request to the network team therefore has one subject: outbound connections from the stack to Anthropic, which the stack needs. They don't have to be direct, because the stack can reach Anthropic through an HTTP forward proxy.